**Every send fails on an older install**

Yusuf works on a team whose machines still run a Claude Code version older than v2.1.281. He had the `/feedback` dialog open when a Remote Control **Stop** reached his session. Since then, each press of send returns `Couldn't send feedback`, even though his network is fine.

His version explains it. Before v2.1.281, every send failed with this message once a Remote Control **Stop** or an urgent cross-session message had arrived while the dialog was open. Retrying inside the same open dialog doesn't help on those versions. The workaround has three steps:

1. Close the dialog.
2. Reopen it.
3. Send the report again.

The failed attempts were never confirmed by the feedback service, so Yusuf should treat them as not received until a send goes through.